Claude Code users often opt out of its permission prompts, according to Anthropic's August 7, 2026 article on auto mode. Anthropic reported that 62% of users had used `bypassPermissions` or clicked "don't ask again" on Bash, the shell tool. It also reported that 25% of interactive sessions started in bypass permissions mode.